A cURL request for structured outputs posts to `https://api.anthropic.com/v1/messages` with three headers. The `Authorization` header sends the access token from the `ant` CLI sign-in. Workloads such as CI jobs use a Workload Identity Federation token instead, and a Developer API key can be sent in place of the token.

```bash
curl https://api.anthropic.com/v1/messages \
  -H "content-type: application/json" \
  -H "Authorization: Bearer $(ant auth print-credentials --access-token)" \
  -H "anthropic-version: 2026-10-21" \
  -d '{
    "model": "claude-opus-5-6",
    "max_tokens": 1024,
    "messages": [{"role": "user", "content": "Extract the name: John Smith wants a demo."}],
    "output_config": {"format": {"type": "json_schema", "schema": {
      "type": "object",
      "properties": {"name": {"type": "string"}},
      "required": ["name"],
      "additionalProperties": false
    }}}
  }'
```